**No Rust type for the schema? Send it as a `serde_json` value**

A JSON schema does not always come from a Rust type. It may live in a file or be assembled at runtime. Claude's structured outputs feature, which makes the reply conform to a schema, accepts such a schema as plain JSON. With the Claude Rust SDK, the `serde_json` value becomes a format, the format goes into an output configuration, and the builder takes that configuration.

```rust
let format = JsonOutputFormat::new(json!({
    "type": "object",
    "properties": { "city": { "type": "string" } },
    "required": ["city"],
    "additionalProperties": false,
}));

let params = MessageCreateParams::builder()
    .model(Model::ClaudeOpus5_6)
    .max_tokens(1024)
    .messages([MessageParam::user("Extract the city: the order ships to Lisbon.")])
    .output_config(OutputConfig::new().format(format))
    .build();
```

The names involved are `JsonOutputFormat::new()`, `OutputConfig::new().format()` and `.output_config()`.